Appending every reply from Claude to the conversation history is a common loop design, and it needs one extra check when slow tool calls are answered as running and resolved later. The reply that ends Claude's turn may contain no blocks at all in `content`. Such a reply should stay out of `messages`. With async tools on the Claude Messages API, this case is called an empty response.